Two fields called `id` appear in a user profile webhook payload, so a parser has to keep them apart. The top-level one, next to `"type": "event"` and `created_at`, identifies the event and looks like `whe_...`. The profile's ID, such as `uprof_...`, is `data.id`. The restriction or ban is identified by `data.enforcement_action_id` (prefix `enac_`), alongside `data.type` and `data.organization_id`. Only IDs are carried, never the profile or action. These events belong to the Claude API's organization webhooks beta, and their delivery isn't live.